**Once a promotion from the Claude for commerce merchant agent has passed the store's limits and shows up as a card, are the checks over?**

There's a second round. Guardrails are checked when a change is staged and again when it is applied. They include maximum price move, promotion depth, restock size, campaign budget, and protected fields. The card that you're looking at is a preview of a staged change, which is a proposed write with a server-generated ID that hasn't taken effect yet. In the open-source Claude for commerce blueprint, every write that the merchant agent proposes takes this form, whether it's a listing update, a price change, an inventory action, a promotion, or a campaign.